**How each tool call appears in the spreadsheet analyst chat**

Every tool call in the assistant-ui Claude Managed Agents quickstart gets a card. An `edit` appears as a unified `DiffViewer` diff from `old_string` to `new_string`. A `web_search` shows its query as a chip above source cards built from `search_result` blocks, and `web_fetch` shows a URL plus a preview. `read`, `write`, `glob` and `grep` show a path or pattern with collapsible output. `bash` gets a terminal: command, approval gate, stdout, errors in red. MCP tools and other tools without a card use `ToolFallback`. The cards form a render-only toolkit, needing neither a client `execute` nor a build plugin, in `components/tool-uis/`.